tinyshop, the sample shop service in Anthropic's claude-cookbooks repository, includes a web page that starts with this command:

```
python -m tinyshop.web --port 8000
```

It serves one page on 127.0.0.1, with the same demo data every time. The page calls the API as JSON and says who is signed in with the `X-User` header.